**Q: Must we bring our own encryption key to offer EFS? And if we do, when can we register it?**

Customer-managed keys are optional for a platform offering Enterprise Frontier Safeguards (EFS) on Claude Platform. If you want one, whether it belongs to you or to a customer, timing matters, because access to these keys can take a day longer to arrive than EFS access. In the Claude Console, open the Data retention page (platform.claude.com/data-controls/retention), select **Organization**, and look for **Encryption keys**. Until that entry appears, don't register the key and don't create the workspace. Should a day pass with **Encryption keys** still absent, ask your Anthropic account team or contact support.